A researcher who studies group discussions has connected her analysis script to a Zoom test meeting. The connection stays up, but not one byte of sound has come through.

The Zoom RTMS troubleshooting guide in the partner-built Zoom Plugin for Claude (anthropics/knowledge-work-plugins) names three causes of missing audio data: a wrong `media_type` in the handshake, no participants speaking, or audio not enabled in the meeting. `media_type` is the bitmask that says which media the app wants, and the first fix is to verify that it includes AUDIO (1):

```javascript
media_type: 1  // Just audio
media_type: 9  // Audio + Transcript
media_type: 32 // All media
```

The second fix is to wait for a participant to speak, which applies to a test meeting where everyone is quiet. The third is to check the meeting's audio settings.